In Anthropic's Python SDK, `client.user_profiles.delete(profile_id)` sends `DELETE /v1/user_profiles/{id}` to the Claude API. A user profile is the record you create for one end customer, and this call removes it along with the details you supplied, including `name`, `external_user_details`, and `metadata`. There is no undo. Anthropic's trust and safety records about that user profile ID remain, and so do your workspaces and their stored data, such as files and message batch results.

```python
client = anthropic.Anthropic()

deleted = client.user_profiles.delete(profile_id)

print(deleted.id)
```